An events agency has asked Carlos for a Windows app that processes conference video. The client will let the app broadcast from meetings but hasn't allowed it to record, and Carlos fears that his capture code must be rewritten.

Only the starting call changes. The Windows Meeting SDK guide in the Zoom plugin for Claude offers Raw Streaming as the alternative for an app that has streaming permission instead of recording permission. The app gets the live stream controller from the meeting service and starts a raw live stream:

```cpp
IMeetingLiveStreamController* streamCtrl = meetingService->GetMeetingLiveStreamController();

SDKError err = streamCtrl->StartRawLiveStream();
if (err != SDKERR_SUCCESS) {
    std::cerr << "[VIDEO] StartRawLiveStream failed: " << err << std::endl;
    return;
}
```

After `StartRawLiveStream()` succeeds, the same subscription process applies as for raw recording, so Carlos keeps the code that subscribes to video.